Preparing for a client meeting might mean reading a deck in a Pitch folder on the computer, checking the calendar for the meeting, and looking up the client's latest news on their website. That request touches three kinds of material: local files, a tool linked through a connector, and the web. Checking a folder of invoices against Gmail bills and vendor websites follows the same pattern. The place where Claude can use all three within one task is the Claude desktop app.